Whether a Claude Managed Agents session on Amazon Bedrock (beta) runs a single-threaded agent or a coordinator can be read from one value in the session object. Null there means single-threaded. An object whose `type` is `"coordinator"` means that the agent can spawn other agents as session threads, and the complete definition of each one it may spawn is listed under `agents`. The value to inspect is `multiagent`, inside the session's `agent` field.